`ShoppingSessionState` and `MerchantSessionState` hold provenance, the record of ids that a session has read, in the anthropics/commerce-agents reference agents. The state is saved with the session when the request or turn ends, through `SessionStore` in `examples/demo_common/sessions.py`, as a versioned state document beside the transcript. A request on another process loads it from there. Each provenance map keeps its newest `PROVENANCE_CAP` records (`remember` in `commerce_common/types.py`), and an id that has been dropped needs a fresh read.